**Postmortem (illustrative): four paid rounds and nothing to ship**

*Background.* In this example, a team tuned the prompt of a ticket-routing feature built on the Claude API. They ran a hillclimb, a loop in which an analyzer studies results on a train set, a change is made, and the eval is run again. A held-out test set served as the check.

*What the team saw.* Train scores climbed healthily while the held-out score did not move. One round also reported a sudden jump in the headline number.

*Cause 1: the train slice was chosen by score.* The team had filled train with the cases that scored worst at baseline. That choice did damage in two ways. The analyzer was shown nothing except pathological cases, so its fixes addressed the tail and missed the wider population of tickets. Selection on low scores also brought regression to the mean: those cases scored better on a re-run through chance alone. A solid train gain beside a flat held-out set is the signature of a split picked this way.

*Cause 2: the jump came from an aggregate field.* When the team recalculated the headline from the raw per-case `grade` values, the jump vanished, because the aggregate had mixed per-rep and per-case figures. Confusing a mean with a sum creates the same kind of phantom breakthrough. A number that will be reported should be recomputed from the raw rows.

*Why it was costly.* The grader and harness had been reviewed and were correct, so nobody asked whether the eval could detect the change being sought. A correct eval can still lack that resolution. The question belongs before the first full pass and again before round 1, and the team asked it only after paying for four rounds.